A podcast platform turns transcripts into long articles and asks Claude for as much output as possible. Editors want a dashboard showing how long each draft is and whether it finished or ran out of room.

Two parts of the Claude Messages API response supply this. `response.usage.output_tokens` reports how many tokens were generated, and `stop_reason` says why generation ended. In Python:

```python
response = client.beta.messages.create(
    model="claude-opus-5-6",
    messages=[{"role": "user", "content": prompt}],
    max_tokens=20000,
)
tokens = response.usage.output_tokens

match response.stop_reason:
    case "model_context_window_exceeded":
        print(f"Generated {tokens} tokens (context limit reached)")
    case "max_tokens":
        print(f"Generated {tokens} tokens (max_tokens reached)")
    case _:
        print(f"Generated {tokens} tokens (natural completion)")
```

A value of `model_context_window_exceeded` means the draft got the maximum possible tokens given the transcript's size. With `max_tokens`, the draft got exactly the number requested. This code treats every other value as natural completion.